A logistics company's engineer has brought up containers on a Linux host so that Claude can reach an internal shipment-tracking MCP server. Everything starts cleanly, yet she can't tell whether a dispatcher could actually look up a parcel.

For an MCP tunnel in Claude Enterprise deployed with Docker Compose, the test is a real tool call made by a member of the organization. Only that call proves that the tunnel's domain and certificate are correct. An Owner has already added the server as a custom connector, the claude.ai entry that holds the server's tunnel URL. The member then does three things:

1. Finds the connector in their connector settings in claude.ai.
2. Clicks **Connect** to sign in.
3. Asks Claude to use one of the connector's tools, such as a shipment lookup.

The engineer confirms the result afterward in the log of `mcp-proxy`, the tunnel stack's proxy.